**Q: So with the Binder Gauntlet declaration the model can help plan our binding assay, but going through the assay results is a separate matter. Have I got that right?**

You have. Anthropic's Binder Gauntlet guide, in the anthropics/life-sciences repository, says that help with planning expression constructs or the binding assay fits under the results paragraph of its declared use case statement "only as far as planning goes". Reviewing assay data and designing the next round of binders is different work: the guide identifies it as the design-make-test-loop library entry and says it is better declared when your team gets there. A declared use case is the statement of intended work against which the access program reviews an organisation's traffic.